Starting a new project with the Claude Files API? Send no beta header, because the API is out of beta. Maintaining older code is a different case: it can stay as it is, receiving the same beta response shapes it was written against. The response format switches to the current one only when you remove the header, so update your parsing in the same change. The header in question is `anthropic-beta: files-api-2025-04-14`.